Uppercase prefixes are how mitochondrial, ribosomal and hemoglobin genes are recognized in human single-cell RNA-seq data. A name starting with `MT-` is treated as mitochondrial, one starting with `RPL` or `RPS` as ribosomal, and one starting with `HB` as hemoglobin, with the exception of HBP1, which is not counted. This set of Homo sapiens patterns (`MT-*`, `RPL*`, `RPS*`, `HB*`) is the one documented for quality control in the scverse guidelines of Anthropic's single-cell-rna-qc skill, part of the bio-research plugin.